**Garbled terminal text and pasting images on WSL**

WSL users of Claude Code 2.1.157 could drag images in from Windows Explorer, and they received fixes for screenshot paste on Windows 11 and for image paste with `alt+v`. Garbled-text rendering was another target of that release. To prevent it in VS Code, Cursor and Windsurf integrated terminals, GPU acceleration was now turned off by running `/terminal-setup`.